A catering company has built an agent that prepares event proposals, and the company has a particular procedure for doing so. The developer wants that know-how to exist as something his code can create and manage on Claude Platform, since today it lives in a text snippet pasted between projects.

The Skills API is the part of the Claude API for creating and managing custom agent skills. It has these endpoints under `https://api.anthropic.com`:

```http
POST /v1/skills
GET  /v1/skills
```

He sends a `POST` to `/v1/skills` to create the proposal skill and a `GET` to the same path to see which skills exist. Direct HTTP requests that call Claude carry a credential header, `anthropic-version` and `content-type: application/json`, and a client SDK sends those for him. The Skills API is not one of the beta APIs, which are Agents, Sessions and Environments.